"What do I actually have to hand over before this can start?" asked a research associate who had been told to gather files for her group's computational binder campaign. For Binder Gauntlet, the Claude Code skill in Anthropic's `anthropics/life-sciences` marketplace that designs de novo miniprotein binders, three inputs are required.

The first is the target domain's sequence and boundaries, given as a UniProt accession, a residue range and a FASTA file. The second is a set of experimental structures that contain the domain, as mmCIF or PDB files from the Protein Data Bank. The third is `TOOLS.md`, a one-page Markdown file stating where the GPU work runs and how to call each installed tool; Claude reads it first and writes every tool call from it.

The reference panel and the target alignment are recommended. A counter-target and prior knowledge are optional.